# Worked example: reading the numbers after publishing to Anthropic's directory

A company that sells a scheduling product builds a Claude plugin. It contains two skills, which teach Claude the company's workflows, and an MCP connector that points at the MCP server the company hosts, so that Claude can reach the product's data. The team submits the plugin to Anthropic's directory, the catalog inside Claude where people add plugins and connectors. It also submits the MCP server as a connector, which is the advised step even when a plugin already references that server. Both are checked by Anthropic and listed.

Some time later the team has four questions, and since both items are directory listings, all four are answered in the developer portal.

1. **How many people added the plugin, and how do its versions compare?** The plugin listing's figures include installs and versions.
2. **Does anyone trigger the second skill?** The same figures show how often each skill runs, and how often each MCP server runs, along with error rates.
3. **Which of the server's tools get used, and from which product?** This belongs to the connector listing. Its dashboard splits usage by tool and by product.
4. **Is the server in good shape, and what is failing?** The connector dashboard shows server health and an error breakdown.

The two listings therefore answer different questions: the plugin's figures describe the package and its parts, while the connector's dashboard describes the server.